**Design standard of competitive-analysis**

The design standard of the `competitive-analysis` skill in anthropics/financial-services opens with four rules for competitive landscape decks. Slide titles are insights and not labels: "Scale leaders pulling away from niche players" is preferred to "Competitive Analysis". Signposts are quantified, so "Margin below 40%" replaces "margins decline". Ratings show the actual figure beside the dots, as in "●●● $160B". Charts are real chart objects and not text tables dressed up to look like charts.